A budget spreadsheet filled in with Claude Haiku 4.5 token counts does not predict spending on Claude Haiku 5.5. Both the counts and the prices have to be replaced with the newer model's, and Claude Haiku 5.5 charges higher prices for long prompts. Reusing measurements taken on Claude Haiku 4.5 is the mistake to avoid. Fresh numbers come from counting the prompts again with the `model` parameter set to `claude-haiku-5-5`.